Jonas runs a Kubernetes cluster whose tokens name an issuer address that resolves only inside the company network. He wants Anthropic to trust those tokens and asks whether the address has to be opened to the internet.

That depends on the key mode he picks in the Claude API's beta Create Federation Issuer endpoint, `POST /v1/organizations/federation_issuers`, which registers an OIDC issuer for workload identity federation. When `jwks.type` is `discovery` and no `discovery_base` is set, Anthropic fetches the discovery document from the issuer URL, so that URL must be publicly reachable over HTTPS. Discovery is also what applies when `jwks` is omitted.

With `explicit_url` (keys fetched from a fixed JWKS URL) or `inline` (a static key set), the issuer URL is never fetched. It is only matched against the JWT's `iss` claim, so Jonas can keep the internal address by choosing either of those modes.